# Skills in Claude Code

A skill in Claude Code is a folder of instructions and resources that Claude Code can discover and draw on to carry out a task more accurately. The core of every skill is a file called `SKILL.md`, and the frontmatter at the top of that file (a short block of metadata) gives the skill a name and a description.

Skills exist because people who work with Claude Code tend to repeat themselves. One developer explains how pull request feedback should be organized at the start of each review. Another restates a commit message format before every commit. A skill replaces that repetition: the guidance is written down a single time in markdown, and Claude Code applies it on its own whenever it becomes relevant.

Relevance is judged from the description. When a request arrives, Claude reads it, compares it with the descriptions of all available skills, and activates those that match. A request to review a pull request leads to the skill whose description covers reviewing PRs.

This matching is light on context. At first Claude Code loads nothing from a skill except its name and description, so skills do not fill the context window. A PR review checklist stays out of context during a debugging session and enters only when someone asks for a review.

Two properties together distinguish skills from the other ways to customize Claude Code, namely CLAUDE.md instruction files and typed slash commands. Skills are automatic, since nobody has to invoke them, and they are task-specific, since they load for the work they describe. Of the three options, only skills combine both.